Code that inspects what a Managed Agents session's agent is equipped with has to handle two kinds of skill and three kinds of tool. In the session object from the beta Create Session endpoint (`POST /v1/sessions`) of the Claude API, a skill a user created comes back as `BetaManagedAgentsCustomSkill`, while one that Anthropic manages comes back as `BetaManagedAgentsAnthropicSkill`; both appear in `agent.skills`. The agent toolset, MCP toolsets and custom tools appear in `agent.tools` as `BetaManagedAgentsAgentToolset20260401`, `BetaManagedAgentsMCPToolset` and `BetaManagedAgentsCustomTool` respectively.